Before wiring it into a ticketing bot, a QA tester named Obinna wants a tiny, easy-to-check test that Claude on Amazon Bedrock can be made to halt at a chosen piece of text.

A stop sequence, a string that ends Claude's response the moment it is generated, does this. The Claude with Amazon Bedrock course on Claude Academy demonstrates it with counting, in Python. Its helper `add_user_message` adds the user's text to the list, and its `chat` helper passes `stop_sequences` to `client.converse` as `stopSequences` inside `inferenceConfig`.

```python
messages = []
add_user_message(messages, "Count from 1 to 10")

chat(messages, stop_sequences=["5"])
```

The result is "1, 2, 3, 4,". Claude stops when it reaches 5, and the "5" itself is left out, so Obinna's test should expect the reply to end after the 4 and its comma.